**Checking a TestDino connection or finding a projectId**

A user of TestDino may need to know whether the connection is up, whether their PAT is working, which organizations and projects are available, or which `projectId` identifies the project they mean. One skill covers all four needs. It belongs to the TestDino plugin, found in the GitHub repository anthropics/claude-plugins-community, which makes test data such as CI results and flaky-test history reachable from AI agents. That skill is named `testdino-health`, and its file is `testdino/skills/testdino-health/SKILL.md`.